Subsection letters, paragraph numbers and volume/page numbers carry the highest fabrication risk among model-knowledge citations, so they are tagged `[verify-pinpoint]` and should always be checked against a primary source. Agency guidance, case holdings, implementing regulations, thresholds, effective dates and post-2023 amendments get `[verify]`. Stable, well-known references, for example FTC Act § 5, GDPR Art. 33 and CCPA § 1798.100, get `[settled]`, which lowers their priority but still calls for verification before filing. This three-tier tagging scheme belongs to the dsar-response skill in Anthropic's privacy-legal plugin.